**Migration checklist: moving a streaming TypeScript service from a thinking budget to Claude Opus 5.6**

This checklist applies to a service that streams Claude API responses through the TypeScript SDK and was built for an older model, one that takes `thinking: {type: "enabled", budget_tokens: N}`.

1. **Replace the budget form.** Adaptive thinking, written `thinking: {type: "adaptive"}`, is the setting for Fable and Mythos 5/5.1/5.2, Opus 4.6 and later, and Sonnet 4.6 and later. The `enabled` form with `budget_tokens` belongs to models older than those.

2. **Search for leftovers.** Claude Opus 5.6 rejects `budget_tokens` with a 400 error, and it rejects `disabled` in the same way. Claude Sonnet 5.6 and Claude Opus 5.5 share this rule, so any code path that turns thinking off must be removed for all three.

3. **Opt in to visible thinking.** The `display` field controls whether thinking text is returned. It defaults to omitted, meaning empty thinking text, on Fable 5/5.1/5.2, Mythos 5/5.1/5.2, Opus 4.7 and later, and Sonnet 5 and later. A service that shows reasoning to its users has to ask for `"summarized"`:

```typescript
const stream = client.messages.stream({
  model: "claude-opus-5-6",
  max_tokens: 64000,
  thinking: { type: "adaptive", display: "summarized" },
  messages: [{ role: "user", content: "Compare these two shipping plans" }],
});
```

4. **Recheck the timing of the interface.** With Claude Opus 5.6, and equally with Claude Sonnet 5.6, the summary is delivered only once its thinking block has finished. A panel designed around a steady trickle of thinking text needs a waiting state for the period before the summary lands.